Isolating the time a model spends reading input on the Claude API means removing output time, cache effects, and service load. A one-token reply (`max_tokens=1`) handles the first. An uncached prompt that nobody has sent before handles the second, and a timestamp tag makes it unique. In Python, with `text` as the prompt body:

```python
system = f"(length {time.time_ns()})\n\n{text}"
```

Taking the fastest of three runs handles the third by leaving out moments when the service was busy. What remains is reading time plus a fixed overhead. The Claude Cookbook's latency guide sends these requests from a function called `read_prompt()`.